**LetsFG's flight and hotel tools**

The LetsFG plugin in the Claude marketplace lists its tools by name. Those for flights include `search_flights`, `search_flights_flexible_dates`, `find_airports`, `get_flight_results`, `get_flight_details`, `present_flight_options`, `book_flight` and `get_flight_booking`. Those for hotels include `resolve_hotel_city`, `get_hotel_results`, `get_hotel_details`, `present_hotel_options`, `book_hotel`, `get_hotel_booking` and `cancel_hotel_booking`. LetsFG is a plugin that compares flight and hotel options before the user pays and then books them.